Labelling positions as samples does not make them acceptable in a saved portfolio, whether it is filed under the household's name or another one. Only real holdings qualify: those from the portfolio platform, those from the custodian where it supplies the shared figures, or those the advisor uploaded or pasted, adjusted by an advisor-named proxy or exclusion for a position that failed to resolve. Without such holdings there is nothing to build from, so the analytics platform (BlackRock Advisor Center, for example) is left out as if unconnected, and Claude says so. These instructions belong to the `/pre-meeting` skill in Anthropic's Claude for Financial Advisors.